The WIF with Kubernetes pattern is an alternative way for Google Kubernetes Engine (GKE) pods to use Workload Identity Federation (WIF) with the Claude API. Pods mount a projected `serviceAccountToken` volume and rely on the cluster's own OpenID Connect (OIDC) issuer:

```text
https://container.googleapis.com/v1/projects/PROJECT/locations/REGION/clusters/CLUSTER
```

No Google service account binding is involved. The other route binds the Kubernetes service account to a Google service account and uses the issuer `https://accounts.google.com`.